# Risk register for a Claude Tag API rollout

This register covers a project that configures Claude Tag (Claude responding to mentions in Slack channels) through the Claude Tag API. The first two rows decide whether the project can start. The last three are the standing risks to plan for once it runs.

| Risk | Why it exists | Response |
|---|---|---|
| The organization has no access. | The API is a beta offered to Claude Enterprise organizations and to no other kind. | Confirm Enterprise status before writing code. |
| Only some requests are allowed. | An Enterprise organization with a restricted compliance configuration, such as zero data retention, can send only `GET` and `DELETE` requests. | Find out whether such a configuration applies, and drop any design that needs another HTTP method if it does. |
| The credential is exposed. | An Enterprise Admin API key belongs to the organization and stays valid after its creator leaves. | Don't share the key, and keep it out of source control. Read it from `ANTHROPIC_API_KEY`. |
| Scripted values are overwritten. | People edit the same settings in claude.ai and Slack, and the later change wins. | Use Claude Tag read-only mode, which blocks most manual changes. |
| Channel data is lost. | Removing a channel from Claude Tag deletes its sessions and memory, with no way back. | Require a second person to approve each removal. |

Two rows leave residual risk. Read-only mode does not catch every manual change, so some overwrites remain possible. The key risk also doesn't shrink with staff turnover, because a departure leaves the key working, and a copy committed long ago is still a usable credential.